**Q: We create new project channels every week, and adding Claude to each by hand is tedious. There are also some channels it should stay out of. Can naming handle both?**

It can, through channel name rules in Claude Tag, which is Claude working in your team's Slack on Team and Enterprise plans. These are two pattern lists on the Advanced tab of the admin console's Slack page (the organization-wide root) and of each workspace's page. Auto-join channel patterns add Claude Tag to new public channels whose names match, so that list covers your weekly project channels as long as they're public. Blocked channel patterns work the other way and keep Claude Tag out of any channel whose name matches.